To stop other people from adding a Claude Code Discord plugin bot to new servers, the owner changes a setting on Discord's side rather than in the plugin. Once it is switched off, installation is limited to the owner's account, and enforcement comes from Discord, not from the plugin's running process. This first gate on access is the **Public Bot** toggle, found in the Discord Developer Portal on the Bot tab. New bots have it enabled unless the owner turns it off.